A developer at a logistics firm built a small dashboard that counts new skills each week, and one skill that a colleague had clearly just created never showed up in the count. The dashboard reads Anthropic's Compliance API activity feed, `GET /v1/compliance/activities`, filtered to `claude_skill_created`.

The gap has a simple cause: a skill that works as a plugin is recorded under plugin activity types instead. For such a skill, `claude_plugin_created`, `claude_plugin_deleted`, `claude_plugin_enabled`, `claude_plugin_disabled`, `claude_plugin_version_created`, `claude_plugin_served_version_updated`, `claude_plugin_security_scan_completed` and `claude_plugin_security_scan_override_updated` take the place of the matching `claude_skill_*` types. One mapping is less obvious: where an ordinary skill records `claude_skill_replaced`, a skill that works as a plugin records `claude_plugin_version_created`.

Requesting both types catches the missing skill, along with every other plugin that was created:

```
GET /v1/compliance/activities?activity_types[]=claude_skill_created&activity_types[]=claude_plugin_created
```